**Worked example: the Systems step of Claude for Manufacturing onboarding**

This illustration follows an estimator through Systems, the first group of the interview run by the `onboarding` skill in the Claude for Manufacturing plugin.

The skill opens with one open question per category and offers no product names, since a list of examples would read as the plugin's preference. The first question is: "First, what you run. What do you use for orders and invoicing?" Design or CAD, maintenance, and documents and email follow. Any name is accepted, and so is none.

Suppose the estimator answers "Infor". That word is ambiguous, so the skill has Claude ask which product is meant. Infor M3 is supported. Infor CloudSuite Industrial and Infor LN are different products with no supported connector.

The estimator says M3, so the connector is tested with this call:

```
MNS150MI_GetUserData_CurrentUser
```

Claude is to read back the company, division, facility and warehouse that the call returns. At this point, and only once, it also states that the plugin cannot get standard cost or quote history from M3.

For maintenance, the estimator names Limble. The skill's model reply is: "No supported connector for Limble. I'll run your maintenance data on exports for now and look at connector options at the end of setup." Claude is told to add nothing further here, which rules out a search, setup steps and any mention of `custom-connector`. Step 12 deals with connector options once, for all systems together.

Every answer goes into the profile's `### Systems` section as a name plus one of four values: `live (supported)`, `live (custom)`, `file` or `none`.